Writing a report script for a retail chain, Wen wants one column that identifies each agent's creator, and she assumes that every kind of creator comes with both an address-style name and a separate ID. Before coding, she checks whether that holds.

It does not hold for the `anthropic_beta_bedrock_agent` resource, which the Anthropic Terraform provider uses for a Managed Agents agent on Amazon Bedrock. `created_by.role_actor` has two read-only strings: `arn`, the IAM role's ARN, and `role_id`, the IAM role's unique ID. `created_by.root_user_actor` has just one read-only string, `arn`, which is the root user's ARN.

Wen's script can therefore read either `arn` or `role_id` from `role_actor`. From `root_user_actor` it can read only `arn`, since that attribute has no ID field.